Sam's usage report lists sessions by long identifiers, and managers keep asking what each one was about. He wants readable headings beside them.

Claude Desktop on third-party (3P) can export conversation titles to his OpenTelemetry collector. They arrive on the desktop application's own stream, `claude-desktop`, as a `desktop_session_title_set` event. The event carries the title of each task and Code session, plus the Claude Code `session.id`, which Sam uses to join the title to his other records.

Two settings are involved. The event is exported only when `otlpDesktopLogLevel`, that stream's log level, is `info` or `debug`. The title text is included only when `otlpContentCapture` includes `userPrompts`:

```json
["userPrompts"]
```

That category also captures user message text, the names of users' projects and, by default, model responses.